Can an outside consultant be given coding access to a recruiting agent without ever being able to read its conversations? The engineering manager at a staffing firm assumes so after spotting a reduced role in the Claude Console that cannot open Claude Managed Agents sessions.

That role is Workspace Limited Developer, and it does not give that guarantee. Its restrictions apply only to the Claude Console's interface. They help keep members from seeing session content by accident, and they are not a security control. Once the consultant uses an API key or signs in with `ant auth login`, they have the same access as a Workspace Developer, and the role itself permits creating and managing API keys.

The role suits a trusted person who should not stumble on session content while browsing the Console. The manager should not count on it to keep that content from someone using the Claude API.